When a tool call in a Claude Managed Agents session pauses for approval, the client answers by sending an event that names the call and gives a verdict. The call is identified by the `id` of its tool use event, copied into `tool_use_id`. The verdict goes in `result`, where `"deny"` rejects the call and `"allow"` approves it. The event type is `user.tool_confirmation`, sent through the beta sessions API. A rejection built in TypeScript looks like this:

```typescript
const event: Anthropic.Beta.Sessions.BetaManagedAgentsEventParams = {
  type: "user.tool_confirmation",
  tool_use_id: call.id,
  result: "deny"
};
```